**Which tools come with the LOIS connector for Claude?**

Two: `ask_lois` and `handshake`. Those are the tools named on the Claude marketplace listing for LOIS, which is Filevine's legal AI assistant. The connector as a whole lets you ask about the documents in one Filevine matter from inside Claude and get an answer drawn from them, without opening the LOIS console. It is read only, it runs as the signed-in user, and it requires a Filevine account with the LOIS product.